**Q: Once I hand my desktop over to Claude, what happens? Do I see anything while it works, and what do I end up with?**

In a Claude Desktop organizing task, Claude scans the desktop, assigns each file a category and builds a folder structure. Progress updates appear as it goes, and a summary of the changes comes at the end. In one example, more than 180 scattered items became five folders: Screenshots (19), Photos (53), Videos (18), Documents (24 items such as notes, CSVs and forms) and Projects (75 code project folders). That summary also had a "Cleaned up" list, which recorded removing 3 empty junk files and 4 empty folders and consolidating backup folders into Documents.